"Is there a switch on the whole job for how hard Claude works?" asks a developer at a garden supply shop, who is queuing hundreds of short product questions to be sorted overnight. She has been searching the arguments of the call that submits the job.

With the Message Batches API in Python, the setting lives on the individual request. `output_config={"effort": "low"}` goes inside `MessageCreateParamsNonStreaming`, alongside `model`, `max_tokens` and `messages`, so each request in a Message Batch carries its own effort:

```python
from anthropic.types.message_create_params import MessageCreateParamsNonStreaming
from anthropic.types.messages.batch_create_params import Request

request = Request(
    custom_id="question-0",
    params=MessageCreateParamsNonStreaming(
        model="claude-haiku-5-5",
        max_tokens=1024,
        output_config={"effort": "low"},
        messages=[{"role": "user", "content": "Seeds, tools or soil (one word): Will this trowel rust?"}]
    )
)
```

To run every question at low effort, she includes the line in each request she builds. The cap stays at 1024 because Claude Haiku 5.5 thinks by default and that thinking counts toward `max_tokens`.